A GitHub branch ruleset on the default branch is a startup condition for the Sentry autofix server in anthropics/claude-quickstarts. It must have "Require a pull request before merging" and "Block force pushes" enabled, enforcement set to Active, and an empty bypass list; otherwise the server refuses to start. A classic branch protection rule does not pass, since it exempts repository admins unless "Do not allow bypassing the above settings" is ticked, and the token usually belongs to an admin. Where a GitHub plan offers no rulesets on private repositories, the demo repository can be made public.